**Batch, gRPC, and form requests to Google from Claude Tag**

Claude should send Google calls one at a time instead of as an HTTP batch, because Agent Proxy turns away paths that start with `/batch`. The proxy likewise stops gRPC, gRPC-Web, and `$rpc` framing, form bodies like `multipart/form-data` or `application/x-www-form-urlencoded`, and the OAuth 2.0 token endpoint at `oauth2.googleapis.com/token`. These refusals (current behavior, may change) apply to a Claude Tag federated Google Cloud identity whenever **Block requests that mint new credentials** is on.